**What must my own sandbox image start, besides the worker?**

*Building a custom image for self-hosted Claude Managed Agents. Sessions will have repositories attached. Is launching the worker enough?*

No. The image has to run the `cma-with-repositories` script before the worker, the process that runs tools such as `bash`. That script is what clones the session's repositories.

If a repository later turns out to be missing from the sandbox, don't begin with the image. A failed clone produces a `session.error` event that names the cause, so look for that event in the session and fix what it reports. Only when there's no such error should you go back and confirm that the image runs the script ahead of the worker.